Any industry, 1–50 employees: that is the ideal customer profile (ICP) assumed when a business owner has not described the kind of company they want as a customer. The default supplies something to compare a HubSpot lead's company against, and that comparison yields a company fit score on a scale of 0 to 25. The rule belongs to lead-triage, a skill in the Small Business plugin that Anthropic keeps in the anthropics/knowledge-work-plugins repository on GitHub.